**Routing a conversation onto Claude Sonnet 5.5**

Whether earlier reasoning survives a mid-conversation switch on the Claude API depends on which model wrote the `thinking` blocks. With Claude Sonnet 5.5 as the destination, blocks written by Claude Opus 5, Claude Opus 5.5, or a Fable or Mythos model are left out of the call, while the request itself succeeds. Blocks from Claude Haiku 5.5, Claude Sonnet 5, Claude Opus 4.8, Claude Haiku 4.5 or earlier models are kept. The dropped ones are reported, with the beta header, under the reason `model_binding_mismatch`.